**Model identifiers in the Go SDK: why a string is enough**

Go programmers tend to trust a named constant over a string literal. For model selection in the Claude API Go SDK, that habit points the wrong way.

The type `anthropic.Model` is declared as an alias for `string`. A model is therefore chosen by writing its id in quotes in the `Model` field of `anthropic.MessageNewParams`:

```go
Model: "claude-opus-5-6",
```

Four ids cover the current choices:

| Need | Id |
|---|---|
| Default when nothing else is specified (Claude Opus 5.6) | `"claude-opus-5-6"` |
| Fable, the most powerful model | `"claude-fable-5-2"` |
| A cheaper tier, current generation | `"claude-sonnet-5-6"` |
| A cheaper tier, current generation | `"claude-haiku-5-5"` |

The SDK does ship typed constants whose names begin with `anthropic.ModelClaude`. They arrive later than the models they name, so the list in a particular release can consist entirely of previous-generation models. A developer who browses that list and picks an entry may end up on an older model without meaning to. Availability as a constant is not a selection criterion.

String ids have no such delay, because every model can be named by its id on every version of the SDK. A project pinned to an older release can write `"claude-fable-5-2"` even if that release defines no constant for Fable. Anyone who still wants a typed constant for a current model should confirm in the SDK release notes that it exists instead of assuming so.